MCPs / Connectors and Enterprise Search, also called "Ask Your Org", are Claude Enterprise features with the same status under Anthropic's Business Associate Agreement (BAA). Both are available to use, but sending data to third parties through either one isn't covered under the BAA. Administrators who enable these features are responsible for ensuring that their workforce uses them in compliance with applicable legal obligations.